**Q: I sit through so many meetings that I lose track of what we actually agreed on. If I hook TwinMind up to Claude, can I just ask it in plain English what got decided?**

Yes. TwinMind is an AI meeting memory app that captures and transcribes meetings, and its connector gives Claude the ability to search your meeting notes and summaries. The example question in TwinMind's Claude marketplace listing is "What did we decide about the Q4 launch?" For a question like that, Claude searches the notes and summaries that TwinMind holds, and the listing says the answers you get are grounded in your actual conversations.